**The /security-review command**

`/security-review` is a Claude Code command that runs an ad-hoc security analysis from the terminal before code is committed:

```
/security-review
```

Anthropic's guide "Scaling agentic coding across your organization" describes it as using a specialized security-focused prompt. That prompt checks for common vulnerability patterns, including SQL injection risks, cross-site scripting (XSS) vulnerabilities, authentication and authorization flaws, insecure data handling, and dependency vulnerabilities.